A manager asks in December how Claude Code usage looked back in September. The question is whether records that old can still be fetched. Historical analytics data for Claude Code is retained and stays accessible, and no deletion period has been specified for it. The September figures come from the Claude Code Analytics API, one day per request, using each past date as the `starting_at` value.